Writing a runbook for the night shift, a hotel group's developer wants one action for each odd result that can appear when checking the link between Claude and the housekeeping MCP server.

The connection check for a Claude Enterprise MCP tunnel searches the tunnel client's log for `relay authenticated`, the sign that Anthropic accepted the connect token. The runbook can map results like this:

- **No log lines in the first seconds:** run the search again.
- **Still no `relay authenticated` line:** follow the troubleshooting for "The tunnel client never connects".
- **A route name missing from the lines:** add the route.
- **A Helm pod that stays below `2/2` under `READY`:** follow "A rollout doesn't finish".

The runbook should also note that a research preview tunnel is covered only on release 3.0.0 or later.